Helen in accounts payable notices that the company name on recent Claude billing paperwork looks different and asks the admin team whether someone edited it, or the address, or both.

An administrator can check the Compliance API. In `GET /v1/compliance/activities`, the activity type `organization_address_updated` records that the organization's billing or shipping address was updated:

```
GET /v1/compliance/activities?activity_types[]=organization_address_updated
```

Four flags show which parts changed: `billing_address_updated`, `billing_name_updated`, `shipping_address_updated` and `shipping_name_updated`. For Helen's question, a `billing_name_updated` value of `true` means the billing name was updated, while `billing_address_updated` covers the billing address. Each flag is optional and can be a boolean or null, so a script should test for `true` explicitly. The same activity includes an `actor` and an optional `created_at`, which identify who made the edit and when.